A client remarks that his private credit fund's value has looked the same for months, and his advisor wants to know before their meeting whether that reflects stability or an old number.

The alts-brief skill in Anthropic's Claude for Financial Advisors plugin addresses this with its stale as-of data flag. The skill notes that private-fund NAVs (net asset values) typically lag a full quarter. It has Claude flag any position whose as-of date, the date the figure was valued, is older than about 100 days. The purpose is to tell the advisor that the number isn't current, so she does not read an unchanged figure as proof that nothing changed. If a position has no as-of date at all, the flag is still named, with a note saying the date is missing.